**If my interview goes out to the public or to someone external, is it still tied to my Claude account?**

No, the link to your account is removed beforehand. Anthropic Interviewer is Anthropic's research survey tool on consumer products such as Claude Free, Pro, and Max. For sessions completed on or after September 29, 2026, Anthropic de-links an interview from your Claude account information first, and only then shares or publishes it externally. This step applies to both cases: sharing the interview outside Anthropic and publishing it. Making an interview publicly available still carries risks, so weigh that option with care if the session offers it to you.